Tunde, a freelance backend developer, is extending his chat bridge so that Claude Code's approval questions reach his phone. He has two questions: where in the file does the listener go, and what data will it get?

His bridge is a channel, an MCP server that Claude Code talks to over stdio, and the feature is permission relay. The handler for `notifications/claude/channel/permission_request` is registered after the `Server` constructor and before `mcp.connect()`. When a permission dialog opens, Claude Code calls it with four string fields:

- `request_id`: five lowercase letters that the reply must echo
- `tool_name`: for example `Bash` or `Write`
- `description`: a summary of the call
- `input_preview`: the arguments as JSON-shaped text

The server must also declare `claude/channel/permission`, which is appropriate only when it authenticates senders. Channels are in research preview, and Team and Enterprise organizations have to enable them explicitly.